The routing guardrail in `build-zoom-contact-center-app` is a short list of rules that tells Claude where to take a Zoom Contact Center request. Its first rule concerns a user who is building an app inside the Zoom Contact Center desktop client. In that case Claude is told to stay on the Zoom Apps SDK path and to use this skill plus the `zoom-apps-sdk` skill. The guardrail's skill belongs to the partner-built Zoom plugin.